**Opening a colleague's personality and coaching profile from Claude**

Finding a coworker and reading that person's personality and coaching profile is possible from inside Claude, provided the user already has permission to view the person and the insights in Cloverleaf. The user searches across their organization and opens the profile they want. This capability belongs to the Cloverleaf integration listed in the Claude marketplace, which requires a Cloverleaf account with completed assessments.